**What's the sequence for retiring one encryption key in favor of another?**

Our platform team is consolidating keys, and one Claude Platform workspace is still on the old one.

**Answer:** Plan for a new workspace. A customer-managed key (CMEK), the key you hold in AWS KMS, Google Cloud KMS, or Azure Key Vault, is attached permanently and can't be detached or swapped.

1. Create the new key and register it with Anthropic.
2. Create a new workspace.
3. As an Organization Admin, select that workspace on the Claude Console's Data retention page, choose the key under **Encryption key**, and save. Do this before the workspace serves traffic, because a key can otherwise take up to a day to take effect.
4. Move your traffic over.

Customer-managed keys come with Enterprise Frontier Safeguards (beta) or Enterprise Data Controls.